**Transcript versus the Events tab. Aren't they the same data twice?**

They present a Claude Managed Agents session (beta) in two different ways inside the Claude Console session viewer.

The transcript is organized for reading. It groups the conversation by model request and includes thinking, tool calls with their inputs and results, and message text as it streams. You can filter its events and copy or download them as JSON.

The **Events** tab, in the Inspector side panel, lists every raw event on the current thread in the order the server sent it. Select an event to see its JSON. Use the transcript to follow what the agent did or to export events, and the Events tab when sequence and raw payloads matter.